The MCPJam connector for Claude works with hosted MCPJam project resources. It does not launch local stdio servers on the user's computer. The connector, listed in the Claude marketplace for testing and improving MCP (Model Context Protocol) servers, lets Claude browse saved servers, inspect their tools and launch evaluation runs, and its access for this work is to what is hosted in the project.